**Q: I'm new to Claude Code. I chose `Exit and stop tasks` halfway through a dynamic workflow. Is all that agent work lost? I opened a new session and Claude began from scratch.**

The work is still there, but it belongs to the old session. With `Exit and stop tasks`, or when you weren't offered `Move to background and exit`, the run stops along with the session, and Claude Code keeps its saved results under that session's directory in `~/.claude/projects/`. Resume that session from your shell:

```
claude --resume
```

Then ask Claude to relaunch the workflow. A fresh session has no earlier run for Claude to relaunch, which is why it started the workflow over.